Lena is training three new support agents at an accounting software firm. They keep asking how a message should sound when the news is a launch, a late delivery or a wrong invoice, and she wants one reference to hand them.

The `/draft-response` skill, part of Anthropic's customer-support plugin, guides Claude in drafting customer replies. It contains a tone spectrum, a table that pairs each situation with a named tone:

| Situation | Tone |
|---|---|
| Good news / wins | Celebratory |
| Routine update | Professional |
| Technical response | Precise |
| Delayed delivery | Accountable |
| Bad news | Candid |
| Issue / outage | Urgent |
| Escalation | Executive |
| Billing / account | Precise |

Precise appears twice, once for technical responses and once for billing or account matters. A launch therefore calls for Celebratory, a late delivery for Accountable and a wrong invoice for Precise.